**The four-step migration order for Claude Fable 5.2**

The recommended migration order for Claude Fable 5.2 has four steps:

1. Sweep the effort levels: set `effort` explicitly to `high`, and run evals at `medium` and `xhigh` too.
2. Review the prompts and harness text carried over from earlier models.
3. Run the longest agentic tasks and record the problem behaviors that appear.
4. Apply fixes one at a time, measuring each one's effect and token cost.

A harness here means the code and text that surround the model in an agent system.